A full-page visualisation that is custom-coded in JavaScript, canvas or inline SVG and reads Pigment data is known as a Pigment Frame. Building one, updating it and troubleshooting it are all tasks for one skill included in Pigment, a plugin in the Claude marketplace. The skill is named `building-pigment-frames`.